Each time the Claude API removes old tool results from a conversation, cached prompt prefixes stop being valid and the developer pays to write the cache again. Later requests are then able to build on the freshly written prefix. This pattern of invalidation, rewrite and reuse is how prompt caching interacts with tool result clearing, the beta context editing strategy whose type is `clear_tool_uses_20250919` (beta header `context-management-2025-06-27`).